Hannah administers her university lab's GitHub organization. A student setting up automated security reviews asks her to install Anthropic's app on the repository, assuming the scan requires it.

It does not. The Claude Security GitHub Action needs no GitHub App. The Claude GitHub App should be installed only when another Claude feature calls for it.

The reason is a token risk. The scan itself runs in a sandbox, but a workflow also has steps outside it. With the permission `id-token: write`, a step outside the scan's sandbox can get the Claude GitHub App's token, and that token can write to the repository.

Hannah can decline the request if security scanning is the lab's only use. If the lab later wants a different Claude feature that needs the App, this exposure is part of her decision.